Informatica Data Exploration, an MCP (Model Context Protocol) server listed as a plugin in the Claude marketplace, gives AI agents direct access to three things across Informatica's IDMC. These are the contents of datasets, insights at the level of individual columns, and queries on golden records, which are the mastered entities held in MDM (master data management).